A climbing gym's route-setting assistant needs to remember every wall, hold set and grading habit from one week to the next. The developer's first sketch creates a separate storage container for each scrap of information, which soon becomes unmanageable.

Memory in Claude Managed Agents (beta) is organized in two levels. The outer level is the memory store, a container scoped to the workspace whose contents persist across sessions. The inner level is the memory, an individual text document inside a store, capped at 100KB.

For the gym, one store can hold the whole facility, with a memory for each wall and another for grading conventions. If the notes on a busy bouldering wall approach 100KB, they are divided into several memories in the same store. Requests for stores and memories use the `agent-memory-2026-07-22` beta header, which the SDK sets for `client.beta.memory_stores.*` calls.